**Q: Setup for the commercial-legal plugin got one of our liability positions wrong. I assume I have to correct it separately in each skill?**

No, one edit covers all of them. In the commercial-legal plugin from Anthropic's claude-for-legal GitHub repository, the cold-start-interview skill (the setup interview that learns how your contracts team works) writes a single document titled "Commercial Contracts Practice Profile" to this path:

```
~/.claude/plugins/config/claude-for-legal/commercial-legal/CLAUDE.md
```

The profile opens by telling you to change it by hand: "Edit this file directly — every skill in this plugin reads it before doing anything. If something below is wrong, fix it here and it's fixed everywhere." Open the file, correct the liability position, and every skill in the plugin reads the corrected version the next time it runs.